**Why the count ends at "1, 2, 3, 4, "**

A request to Claude to "Count from 1 to 10" comes back as `"1, 2, 3, 4, "` in an example from the Claude Academy course on Claude with Google Cloud's Vertex AI. The 5 is missing and a comma and space trail at the end. The cause is this Python call to the course's `chat` helper, which sends the messages to Claude:

```python
answer = chat(messages, stop_sequences=["5"])
```

Generating "5" halts Claude, and the matched string is excluded from what is returned. That string is the stop sequence.